**Q: Which parts of a biologist's work does Claude Science cover, and what is it trying to take off my plate?**

Anthropic's Claude Science research app covers six workflow archetypes, meaning the recurring kinds of work that fill a biologist's day:

1. Literature review
2. Experiment planning
3. Data management
4. Data analysis
5. Figure generation
6. Scientific writing

The product's starting thesis is to remove the toil that lies between these workflows. Anthropic names three examples of that toil: database schemas, format conversions, and package interop (getting software packages to work with one another). These are the things that sit between a question and its answer. The design decisions and the interpretation are meant to stay with you as the scientist.